# How to build a feature comparison matrix with the competitive-brief skill

The `competitive-brief` skill belongs to the product-management plugin in Anthropic's knowledge-work-plugins repository. When it compares products feature by feature, it builds a matrix in three steps.

**Step 1: Define capability areas.** Group features into functional categories that matter to buyers. Use the categories buyers apply when they evaluate products, and set aside the way your own architecture is organized.

**Step 2: List specific capabilities.** Under each area, write out the individual features or capabilities to be compared.

**Step 3: Rate each competitor.** Apply one consistent scale throughout. For most cases the skill recommends its simple scale:

- **Strong** marks a market-leading capability with deep functionality that is well executed.
- **Adequate** marks a functional capability that gets the job done but is not differentiated.
- **Weak** marks a capability that exists but is limited, with significant gaps or poor execution.
- **Absent** means the product does not have the capability.

The ratings go into this template, which has one column for the capability area, one for your product and one for each competitor:

```
| Capability Area | Our Product | Competitor A | Competitor B |
|---|---|---|---|
| [Area 1] | | | |
|   [Feature 1] | Strong | Adequate | Absent |
|   [Feature 2] | Adequate | Strong | Weak |
| [Area 2] | | | |
|   [Feature 3] | Strong | Strong | Adequate |
```

As you fill in cells, draw on real product experience, customer feedback and reviews, not just marketing claims. Because features exist on a spectrum, "How well does it do X?" is a more useful question than "Has feature X". Weight the result by what your target customers care about instead of by total feature count, and add a "why it matters" note to each capability area.